**Reading logs: which computer use form is this agent running?**

An engineer who inherits a Claude desktop agent can identify its form of computer use from a logged request and response. The Claude API offers two forms, and each leaves distinct traces.

**Clue 1: the beta flag.** A request that sends `computer-use-2025-11-24` is set up for the earlier tool, `computer_20251124`. The current computer toolset, `computer_toolset_20260801`, works without any beta header.

**Clue 2: the `tools` entry.** The earlier tool is declared with the name `computer` and the size of the display (the numbers here are examples):

```json
{"type": "computer_20251124", "name": "computer", "display_width_px": 1280, "display_height_px": 800}
```

The toolset's entry has none of those three extra fields:

```json
{"type": "computer_toolset_20260801"}
```

**Clue 3: where the action appears.** Claude requests actions through `tool_use` blocks. With `computer_20251124`, the requested action sits in `input.action`. With the toolset, the block's own `name` is the action, for example `screenshot`, `left_click`, `type` or `zoom`, and the block is marked `"toolset_name": "computer"`.

**Clue 4: the dispatch code.** A handler that branches on `input.action` was written for the earlier tool. One written for the toolset branches on `name` and should iterate over all the blocks in a response, since Claude often issues several toolset calls in one turn. A toolset handler that reads a single block has a bug.

**Interpreting the result.** Finding `computer_20251124` does not by itself mean the agent is broken, because that tool continues to work on the models and platforms that offer it. The log of a valid request will show one form only. The toolset and `computer_20251124` can't share a request, so a port replaces the old entry instead of adding the new one beside it.